**Q: Zoom Video SDK has the same built-in breakout rooms as the Web or iOS SDK, right?**

No. The Zoom Video SDK does not have native breakout rooms, the feature that lets a host divide participants into smaller groups. The Breakout Rooms reference in the Zoom plugin for Claude (in Anthropic's knowledge-work-plugins repository) flags this as important: the Video SDK uses a concept called "Subsessions", and it requires manual session management. In that reference's platform table, the Video SDK's support level is listed as "Different", while the Web, iOS, Android, Windows and macOS SDKs are listed as "Full" and the Linux SDK as "Limited".